**Newbie here. When a custom tool in Claude Managed Agents needs permission, is saying "allow" the whole job?**

It's half of it. A custom tool runs in your own system, so Claude Managed Agents (beta) needs both your approval and the tool's output. When an `agent.custom_tool_use` event has `evaluated_permission` set to `ask` (`evaluatedPermission` in Java and PHP, `EvaluatedPermission` in C# and Go), approve it with the standard `user.tool_confirmation` event. Then run the tool and return a `user.custom_tool_result`. In Python, where `call_tool` is your own function:

```python
client.beta.sessions.events.send(
    session.id,
    events=[
        {
            "type": "user.tool_confirmation",
            "tool_use_id": event.id,
            "result": "allow",
        },
    ],
)
client.beta.sessions.events.send(
    session.id,
    events=[
        {
            "type": "user.custom_tool_result",
            "custom_tool_use_id": event.id,
            "content": [
                {"type": "text", "text": call_tool(event.name, event.input)}
            ],
        },
    ],
)
```

Note the different ID fields: `tool_use_id` on the confirmation and `custom_tool_use_id` on the result.